**Checkouts where `/security-review` can't start**

CI checkouts and single-branch clones fetch too narrow a refspec for Claude Code's `/security-review` to run. The same failure hits repositories that lack an `origin` remote or never fetched it, and remotes whose HEAD names an unpushed branch. A full `git clone` of a remote that has commits avoids the problem, since two conditions then hold: a default branch is advertised, and the refspec includes it. What the failing setups all lack is the ref `origin/HEAD`, which records the remote's default branch.